Finding a timesheet, updating a goal or changing a CRM record stored in Hive can be done from Claude once Claude is connected to the user's Hive workspace. The same connection reaches projects, actions, comments, approvals, resources and other records, for lookup as well as for updates. The Hive plugin in the Claude marketplace is what provides this link.